Thirteen lessons and 1 quiz, taking about 2.5 hours in total, carry a Claude Academy learner from a first conversation with Claude to projects, artifacts, skills, and connected tools. Effective prompting is covered as well. The course built in this format is Claude 101, one of three "Start here" courses in the Claude for higher education collection.